Once a year, Hiro's team refreshes the encryption keys behind its cloud services. His runbook says to create a new key and point each service at it. When he reaches the Claude Workspace that uses his team's own key, he drafts a request that sends a new key ID.

That step needs rewriting. In the Claude API's Update Workspace endpoint (`POST /v1/organizations/workspaces/{workspace_id}`, beta organization API), `external_key_id` references a customer-managed encryption key (CMEK) configuration, and the field is write-once. After a key is attached to a Workspace, it cannot be detached or replaced with another.

Rotation happens on the cloud side instead. Hiro rotates the underlying key on his cloud KMS, which renews the key material, and the Workspace's `external_key_id` stays the same. His runbook entry for this Workspace should point at the KMS and leave the ID alone.